An operational buyer starting the day in Infor M3 can get a morning view of the items needing attention today, with the ranking set by the orders that depend on each item. Late, unconfirmed, blocked and not-yet-sent purchase orders are covered as well. This buyer work is run by m3-buyer, one component of the Infor Industry AI for Claude plugin.